Asking the Claude API how many tokens a prompt contains is something a Swift app cannot do from a Foundation Models session backed by `ClaudeLanguageModel`. The limit comes from Apple's provider protocol, which cannot represent such a request. Token counting consequently sits beside stop sequences, batch processing, the Files API and beta headers among the features absent from Claude for Foundation Models, Anthropic's beta package for Apple's framework.